**Posting to `/v1/oauth/token` with httpx in Python**

`https://auth.claude.com/v1/oauth/token` is the Sign in with Claude (beta) token endpoint. Your back end calls it, so the ID token never passes through the browser. `code` comes from the checked callback, `stored["code_verifier"]` is the saved PKCE verifier, `CLIENT_ID` and `REDIRECT_URI` identify your app, and `client_assertion()` returns a JWT from your identity provider.

```python
AUTH = "https://auth.claude.com"
JWT_BEARER = "urn:ietf:params:oauth:client-assertion-type:jwt-bearer"

response = httpx.post(
    f"{AUTH}/v1/oauth/token",
    json={
        "grant_type": "authorization_code",
        "code": code,
        "code_verifier": stored["code_verifier"],
        "redirect_uri": REDIRECT_URI,
        "client_id": CLIENT_ID,
        "client_assertion_type": JWT_BEARER,
        "client_assertion": client_assertion(),
    },
)
response.raise_for_status()
id_token = response.json()["id_token"]
```

An authentication library might skip security checks if this replaces its own token request.